The `cold-start-interview` skill of the `ai-governance-legal` plugin, part of Anthropic's `claude-for-legal` repository, tells Claude what to pull out of the seed documents a team supplies, such as its AI policy and vendor agreements. Claude is to extract policy commitments and prohibitions, vendor positions with a note of any gaps against the team's stated positions, the impact assessment structure, and lists of approved and prohibited tools. Once the practice profile is written, the skill shows a summary and offers a first task.